**Getting a 403 when I try to delete an invite with the Claude API. How do I find out which error it is?**

Look in the response body at `error.details.error_code`, the field that carries the error code. For the Delete Invite endpoint, `DELETE /v1/organizations/invites/{invite_id}`, the code listed with HTTP status 403 is `sandbox_egress_restricted`. If `error.details.error_code` holds that string, you have hit this error. Base the check on the field's value and not on the status alone, because Delete Invite, like any Claude API method, can also return the API's general HTTP errors.